**A lookup table built by trial and error**

Over two years, the backend of a car-repair estimate tool has collected a file of Claude model names, pasted in from old tickets and chat threads. The developer who now owns it can't tell whether the entries are all the same kind of name, so he labels them "works" or "untested" and leaves it there.

Claude Platform has a page for this confusion. "Model IDs and versioning", at https://platform.claude.com/docs/en/about-claude/models/model-ids-and-versions, explains how model IDs, aliases and pinned snapshots work, so a reader can learn how the three differ.

A model ID is the string that identifies a model on a platform, and it can vary by platform. Claude Fable 5 is `claude-fable-5` on the Claude API and `anthropic.claude-fable-5` on Amazon Bedrock. After reading the page, he can relabel his file by what each entry actually is.